An organization that sits under a parent organization can see `enabled` for the Compliance API in two ways: the parent's configuration passes that state down, or the Compliance API is on for the organization by itself. Outside that second case, the value it reads is whatever the parent's configuration gives. This is how the `state` field behaves in the Claude API's Get Compliance Settings endpoint, `GET /v1/organizations/compliance_settings`.